The carousel-post skill is part of the Saypage plugin in the Claude marketplace. As the listing describes it, the skill plans and builds an Instagram carousel, a post made of several slides, with four elements: a cover that makes people swipe, one point per slide, a summary worth saving and one ask. Before publishing, it checks each slide's crop with Saypage's post preview.